One Agent Skill's directory can contain another complete skill further down its tree when served over MCP. The inner one is identified in the usual way, with the folder holding its `SKILL.md` supplying its `name`. Everything ahead of that folder in the URI's skill path, including the outer skill's own path, counts as the inner skill's organizational prefix. The rules that govern skills in general apply to it as well. SEP-2640 (MCP Skills Extension, created 2026-04-23) calls such a skill a nested skill.